The same Claude model is written differently depending on where Claude Desktop on 3P sends inference. On Bedrock it is an inference-profile ID like `us.anthropic.claude-sonnet-5`, while on Vertex it is a publisher ID like `claude-sonnet-5`. Foundry identifies it by the deployment name, and a gateway by whatever its `/v1/models` endpoint returns. Whichever form applies has to be entered exactly in the entries of the `inferenceModels` key, which populates the model picker.